**Channels work in Claude Code on my personal Max plan but are blocked on my company's Team plan. Why the difference?**

The default depends on the account type. Channels, which let plugins push messages into Claude Code sessions, are gated by the Boolean setting `channelsEnabled`. While it is unset, channels are allowed on Pro, Max and Ultra plans and on Anthropic Console accounts without managed settings. They are blocked on claude.ai Team and Enterprise plans and on Console accounts with managed settings.

The key is managed-only, so your organization has to deploy it, and your own settings file can't hold it:

```json
{
  "channelsEnabled": true
}
```

A value of `false` is the same as unset, so the plan-based default still decides whether channels are blocked.